Lucía has a budget review next week and one slide with a single Claude total on it. She expects to be asked whether it can be lower. For Claude Enterprise spend, a stronger case puts the money next to the work, through three questions taken in order.

First, how much are we spending? A trend tells more than a total, and a view by team or function more than an organization-wide average. Second, what is it going toward? Smart reports show workstreams and types of output, and surveys capture what members say changed for them. Third, does this spend make sense for us? That judgment is the organization's own and can differ by team.

As members settle into unified Claude (chat and Claude Cowork together), the mix of work may keep shifting, so Lucía should name a person or team to review the numbers regularly.